# Worked example: one Friday with a Claude Tag status digest

A product team has Claude Tag in its channel, its tracker connected, and a weekly routine, meaning a task that Claude repeats on a schedule. On Friday the routine runs. Claude collects the decisions from the week's threads, collects the open items from the tracker, checks one against the other, and posts the digest.

Priya, an engineer, reads it and sees that a decision is misdescribed. She replies under the post: "The export feature moved to the next release; it wasn't cancelled." Tomas replies under the same post with a different request: "Please keep an eye on the login timeout ticket." Both replies are open to anyone in the channel. Claude includes Priya's correction and Tomas's watched item in the next digest.

Dana, the project lead, is about to forward the status. The digest lists two items as still open. Before sending anything, she opens the ticket behind each one and confirms its state in the tracker. Every item marked still open in a Claude Tag digest should get this check before the post is forwarded.

While reviewing, Dana notices that the digest says little about what shipped. The routine reads the channel's threads and the tickets and pull requests linked in them, and several merged pull requests were never linked there. She sends one more message asking Claude to add the week's merged pull requests to the digest. Further sources can be added later in this way, and another channel is an equally valid addition.